**Q: The API key I was given isn't tied to a single workspace. How do I tell the Claude API which workspace I mean from my Node/TypeScript service? I went looking for a field on the message request.**

Set it as a header on the client. With the Claude API TypeScript SDK, a key that is not scoped to one workspace is paired with the `anthropic-workspace-id` header, supplied through the constructor's `defaultHeaders` option:

```typescript
import Anthropic from "@anthropic-ai/sdk";

const client = new Anthropic({
  defaultHeaders: { "anthropic-workspace-id": "wrkspc_..." },
});
```

Replace `wrkspc_...` with your workspace's id. Because the workspace lives in the client configuration, the body of your `client.messages.create` calls stays the same. This example passes no `apiKey`, so the key itself comes from the environment, for example `ANTHROPIC_API_KEY`.